**Okay, I've installed `ant`, the command-line tool for the Claude API. How do I log in, and what is it going to ask me? I like knowing what's coming.**

Run this in your terminal:

```bash
ant auth login
```

The command opens your browser, and the sign-in takes place there. On your first sign-in you make up to two selections. The first is an organization, which you choose only if you belong to more than one. The second is a workspace. Someone in a single organization therefore picks just a workspace, while someone in several picks the organization first and the workspace afterward.